**Contiguous windows: front runs, back runs, nothing else**

A contiguous window of the original thinking blocks is the only reduced set that the Claude API's preserved-thinking check accepts, on models such as Claude Fable 5.1 and Claude Sonnet 5.5. You may drop a run from the front, oldest first (after a compaction block, the oldest ones following it), a run from the back, or both. Adjacent thinking blocks within one turn count as one. Removing a block from the middle or reordering blocks fails the block after the gap and all later ones.